**Q: Which header fields can I leave out of a variant manifest in the claude-for-manufacturing plugin if nothing came from CAD?**

Four header fields are optional in the variant manifest that Anthropic's claude-for-manufacturing plugin passes from `design-space-explore` to `trade-study-report`. `base_model` is an object or null, and it is null for a hand-authored manifest. `cad_backend` is an enum or null, with the allowed values `fusion` and `none`. `parametric_check` is an object or null. `generated_at` is a timestamp with a zone, or null.

The contract keeps every CAD-specific field optional so that a person can author a manifest by hand. In its worked example, which was generated through Fusion, two of these fields read:

```yaml
cad_backend: fusion
generated_at: 2026-09-08T10:22:00-04:00
```